Printing a line such as `outc_01a...: satisfied` for a Claude Managed Agents (beta) session takes one request and one loop in Python. The left part of the line is the ID of the outcome, the rubric-graded goal, and the right part is its result, which reads `pending`, `running` or `evaluating` until an evaluation completes. The request is `client.beta.sessions.retrieve`, called on an `Anthropic()` client, and the loop runs over `outcome_evaluations`:

```python
session = client.beta.sessions.retrieve(session.id)
for outcome in session.outcome_evaluations:
    print(f"{outcome.outcome_id}: {outcome.result}")
```